The Kolena connector for Claude has four tools for managing Agents, the codified document reviews at the center of Kolena, and three for managing folders.

Agent tools:

```
kolena_create_agent
kolena_get_agent
kolena_list_agents
kolena_update_agent
```

Folder tools:

```
kolena_create_folder
kolena_list_folders
kolena_update_folder
```

Both groups include create, list and update tools. Of the two, only the Agent group also has a get tool.